While trimming a request builder for a choir's rehearsal-planning app, a volunteer kept the line naming Anthropic's Word package and left the list of tools empty, reasoning that the package alone describes the job.

That request is incomplete. The package is an Agent Skill, a folder of instructions, scripts, and resources, and Skills in the Messages API run in the code execution environment. Naming a Skill in `container` does not replace the prerequisite that the code execution tool appear in the `tools` array. The requirement holds for pre-built and custom Skills alike. The corrected Python call carries both:

```python
client = anthropic.Anthropic()

response = client.messages.create(
    model="claude-opus-5-6",
    max_tokens=4096,
    container={
        "skills": [{"type": "anthropic", "skill_id": "docx", "version": "latest"}]
    },
    messages=[{"role": "user", "content": "Draft a spring rehearsal schedule"}],
    tools=[{"type": "code_execution_20250825", "name": "code_execution"}],
)
```